**Dropped thinking that needs no fix**

A conversation using Claude's preserved thinking, on `claude-sonnet-5-6` for instance, can lose a thinking block without any bug in your code. The model now answering may be unable to read blocks from the model that wrote it, in which case you continue sending the full conversation. The block may also come from a different account, which leads the Claude API to drop it. With the beta header `thinking-binding-controls-2026-08-01`, both appear in `input_transformations` as `thinking_dropped`, with reasons `model_binding_mismatch` and `organization_binding_mismatch` respectively. Write your handler to skip entries with an unfamiliar `type` or `reason`.